A systems administrator has been handed a single credential for the company's Datadog account and wants to know whether it works before building anything on it. The endpoint reference of the datadog-api skill, part of Anthropic's claude-tag-plugins repository, lists a call for this. `GET /api/v1/validate` checks the value sent in the `DD-API-KEY` header and does not need an application key, so the one credential is enough. A working key returns:

```json
{"valid": true}
```

Two related calls sit in the same group. `GET /api/v1/org` returns the organization's settings and ID. `GET /api/v2/api_keys` lists API keys, but it requires an admin application key, which is sent in the `DD-APPLICATION-KEY` header. To see that list, the administrator needs an admin application key in addition to the API key.